**Troubleshooting unexpected tool behavior in Claude Code**

**Claude can't create a file, and no `Edit` deny rule exists.** Look for a `Read(...)` deny rule on that path. Denying reads also blocks Edit and Write there, even for a file that doesn't exist yet, since Claude needs to read back whatever those tools change. Write is subject to this check from Claude Code v2.1.228 onward.

**I copied `Edit(/src/**)` from my permissions into a hook's `matcher`.** That is the wrong format for the field. Parenthesized rules belong to permissions, whereas a hook matcher takes the tool name alone, such as `Edit`.

**A subagent lacks a tool that its `tools` field lists.** A subagent is a helper started by the Agent tool, and its tools always come from the set available to subagents. Listing a tool outside that set grants nothing.

**A subagent has `SubagentHandback` although I put it in `disallowedTools`.** This is expected in auto mode on v2.1.271 or later. The tool delivers the subagent's final report, and most subagents other than forks receive it whether you omit it from `tools` or disallow it.

**An Agent call returned no result.** With agent teams enabled, a call that includes a `name` can start a teammate, whose reports arrive as team messages.

**A subagent already knew the earlier discussion.** It was probably a fork. Where fork mode is on, the Agent tool can launch a forked subagent that inherits the full parent conversation.

**None of the choices in Claude's question fit.** `AskUserQuestion` presents multiple-choice questions when Claude needs a clarification or a decision. Use the `Other` row to type your own answer.